**Q: What kinds of starter agents does the launch-your-agent skill suggest when a founder has no idea where to begin?**

Anthropic's launch-your-agent skill for Claude Code keeps seven archetypes, meaning example shapes for an agent built on Claude Managed Agents, in its `examples-bank.md` file:

1. Data analyst
2. Ops responder with approval
3. Document-producing analyst
4. Engineering agent: issue → PR
5. Assistant that remembers your users
6. Recurring compliance / digest scan
7. Specialist team

Every one traces to an official Anthropic cookbook, doc or blog post. Each archetype lists three things: a v0 (the first version, to build today), the cookbook or doc it comes from, and natural next directions for growing it. During the opening interview, the skill offers the 2–3 archetypes closest to the founder's problem as concrete examples.